Data could reach other people even in an organization that has turned off network egress for Claude's code execution and file creation, if Claude is tricked into saving it somewhere those people can open. Claude is able to read whatever items of this kind the user can open and to save to many of them, shared and public ones included, whatever the egress setting says. The items are artifacts, and where they are enabled, their sharing settings need a separate review.